**`injected_credential_id` as the answer for unlabeled rule events**

`injected_credential_id` on a `ccr_agent_proxy_rule_created` event identifies the Claude Tag Bundle credential behind other rule events that hold no credential ID. The two Activity Feed events are matched by having the same `rule_id`, which works only if the feed recorded the created event. The ID found may be outdated: if a later `ccr_agent_proxy_credential_rotated` event has it in `previous_credential_id`, the new `id` is that event's `credential_id`. The Claude Tag API is a beta for Claude Enterprise organizations.